Programs in the Claude Console, which Anthropic issues to an organization after an approved application, belong to the organization and take effect on its workspaces. They work in one of two ways. Some, including the Cyber Verification Program, apply automatically to every workspace that meets their requirements. Others apply only after an organization Admin assigns workspaces to them.